Gaps between events during a streamed tool call have a known cause in the Claude Messages API. While the model generates a parameter value, the API normally waits for that `input` key and value to be complete before sending them. Tool use also supports a fine-grained mode of streaming for those parameter values. A request with several tools, such as a weather lookup and a document writer, makes the choice separately for each one by enabling `eager_input_streaming` on the individual tool.